Legacy zero data retention, abbreviated Legacy ZDR, is an arrangement under which Claude Opus 5 is available and Claude Fable 5.2 generally is not. Claude Fable 5.2 requires data to be retained for 30 days, and the only exception for Legacy ZDR is express authorization from Anthropic. The Claude API enforces the rule per request: when the calling organization or workspace lacks 30-day retention, a call to `claude-fable-5-2` is rejected with HTTP 400 and the error type `invalid_request_error`.